Whether you need less thinking or none decides how to handle an always-thinking model on the Claude API. When none is the requirement, change to a model that can turn off thinking, such as Claude Opus 5 with `disabled` or Claude Sonnet 5.5 with `between_tools`, each at `high` effort or lower. When less is enough, stay on the always-thinking model, send no `thinking` parameter at all, and bring down `output_config.effort`.